Brightdeck, a plugin in the Claude marketplace that builds presentations inside Claude, offers two download formats for a deck: PowerPoint (.pptx) and PDF. Its listing describes the export as containing "fully editable shapes and text, not flat images," meaning that slides are not delivered as pictures whose contents cannot be changed.